The Granola plugin for Claude hands Claude a user's meeting context from Granola, the AI notepad for meetings. According to the Claude Marketplace listing, that context comes in three forms: notes, AI summaries and full transcripts. One condition applies to part of this material. Transcripts, along with the full meeting history, are available only when the user is on a Granola Business or Enterprise plan.